At the top of a Python file that prints OpenTelemetry spans for Anthropic SDK calls, five names arrive through four import lines. The script needs a client for the Claude API (`Anthropic`), a way to register the provider (`trace`), the provider class (`TracerProvider`), and the processor and exporter that send spans to the console (`SimpleSpanProcessor` and `ConsoleSpanExporter`). The last two share one module.

```python
from anthropic import Anthropic                     # API client
from opentelemetry import trace                     # trace.set_tracer_provider
from opentelemetry.sdk.trace import TracerProvider  # provider class
from opentelemetry.sdk.trace.export import ConsoleSpanExporter, SimpleSpanProcessor
```